A law firm's IT administrator is writing an internal guide to a court data add-on for Claude, and the tool list looks at first like a jumble of two dozen names. The prefixes sort it out. The Trellis plugin, listed in the Claude marketplace, has a Search group whose names begin with `Search-` and an Analytics group whose names begin with `Analytics-`. Each group has its own instructions tool:

```
Search-get_server_instructions
Analytics-get_server_instructions
```

Three general tools carry no prefix:

```
get_server_instructions
list_skills
get_skill
```

The name `get_server_instructions` therefore appears three times in the Trellis list: once without a prefix and once in each group. The administrator organizes his guide under three headings to match: general tools, Search tools and Analytics tools.